# Handover Memo: The Ticket Triage Agent

You are inheriting an agent built on Claude Managed Agents (beta header `managed-agents-2026-04-01`), running `claude-opus-5-6` and managed with cURL. This is the JSON body we `POST` to `https://api.anthropic.com/v1/agents`:

```json
{
  "name": "Ticket Triage",
  "model": "claude-opus-5-6",
  "mcp_servers": [
    { "type": "url", "name": "tickets", "url": "https://tickets.example.com/sse" }
  ],
  "tools": [
    {
      "type": "agent_toolset_20260401",
      "default_config": { "permission_policy": { "type": "auto" } },
      "configs": [
        { "name": "web_fetch", "enabled": false },
        { "name": "web_search", "enabled": false }
      ]
    },
    { "type": "mcp_toolset", "mcp_server_name": "tickets" }
  ]
}
```

**Two tool sources.** All four fields are top-level. The `tools` array holds the built-in toolset, `agent_toolset_20260401`, next to the tools from our remote MCP server. One agent can have both.

**Web access.** Triage does not need the web, so `web_fetch` and `web_search` are disabled. Change `enabled` to true only if the job comes to require it.

**Pauses.** The built-in toolset uses the `auto` permission policy, which means a call can stop and wait for approval. When nobody is watching the run, answer `deny`, and never answer `allow` to every paused call.

**The server entry.** A remote server is declared with `"type": "url"`, a `name` and a `url`. You will find no token in it, because authentication does not belong in the agent definition.

**Where the token is.** It lives in a vault, the store for MCP credentials. Each session attaches the vault at creation by including `"vault_ids": ["vlt_abc123"]` in the body of `POST /v1/sessions`. That vault contains credentials for the very URL the agent declares, `https://tickets.example.com/sse`.